# Pre-flight checklist: running `ant apply` inside a repository you just cloned

Work through these checks before you sync Claude Managed Agents resources from someone else's repo. `ant apply` is the subcommand of Anthropic's `ant` CLI (use 2.18.0 or later) that creates or updates agents, environments, skills, memory stores, vaults and deployments from files.

**1. Can you list the files you mean?** If so, pass them by name. Use `.` or a directory only when you want the whole tree applied. A directory is searched to any depth, so a clone can contribute files you have never opened.

**2. Do you know what the walk accepts?** A file counts as a resource when any one of these is true:
- it has a top-level `type:` key;
- it sits directly in `agents/`, `environments/`, `memory_stores/`, `vaults/` or `deployments/`;
- its name is, or begins with, `agent`, `environment`, `memory_store` or `deployment`.

Every directory that contains a `SKILL.md` is taken as a skill as well.

**3. Does other tooling share those names?** Look for a conda `environment.yml`, a Kubernetes `deployments/` folder and Claude Code plugins. Each can pass the tests above and be applied as if it were a Managed Agents resource.

**4. Have you read the plan?** Print it with every field and change nothing:

```sh
ant apply --dry-run -v agents/summarizer.md environments/cloud.yaml
```

**5. Who says yes?** At a terminal, `ant apply` prints the plan and asks (y)es, (n)o or (d)etails. With no terminal, as in a coding agent's shell, it prints the plan and exits, and it applies only when `--yes` is present. That flag stands for the approval of the user who owns the resources, so it belongs on the command only after that person has seen the dry-run output and agreed.